Images from MCP tools is a beta feature of the Claude API's MCP connector, launched on December 18, 2026. When a request includes the `mcp-client-2026-11-21` beta header, Claude receives the images that an MCP tool returns. The API response also contains those images, placed in the `mcp_tool_result` block, where the calling application can read them.